**Our Java backend calls Claude and the user stares at a blank screen until the whole answer is done. What's the call that gives me events as they come?**

That call is `client.messages().createStreaming(params)` in the Anthropic Java SDK. It takes a `MessageCreateParams` object and returns a `StreamResponse<RawMessageStreamEvent>`, a wrapper around the events of the response. Open it in a try-with-resources block and read the events through `streamResponse.stream()`:

```java
MessageCreateParams params = MessageCreateParams.builder()
    .model("claude-opus-5-6")
    .maxTokens(64000L)
    .addUserMessage("Explain binary search in two sentences")
    .build();

try (StreamResponse<RawMessageStreamEvent> streamResponse = client.messages().createStreaming(params)) {
    streamResponse.stream()
        .flatMap(event -> event.contentBlockDelta().stream())
        .flatMap(deltaEvent -> deltaEvent.delta().text().stream())
        .forEach(textDelta -> System.out.print(textDelta.text()));
}
```

Here the text goes to the console piece by piece. Replace the `forEach` body with whatever forwards the text to your user.